A migration ticket at a bakery-ordering startup has four boxes pre-checked as "inherited": secrets, workspaces, console settings, and the no-retention agreement. The startup is leaving its existing Anthropic organization for Claude Models on Google Cloud (Anthropic managed), the Anthropic-run Claude API reached through a Google Cloud project.

All four boxes should be cleared, because the move creates a new organization and none of these items carries over:

- **API keys:** grant IAM roles on the Google Cloud project instead of creating keys.
- **Workspaces:** recreate them in the new organization.
- **Claude Console settings:** configure them again.
- **Zero data retention (ZDR):** an arrangement on another Anthropic organization doesn't transfer, so request ZDR from the Anthropic account representative.

The ZDR request may not reach every model: Covered Models such as Claude Opus 5.6 need 30-day retention unless the organization qualifies.